`freeze-shas` is an input of the `bump-plugin-shas` action (anthropics/claude-plugins-community) that names pinned plugins to hold at their current `source.sha`. The action skips the bump for each listed plugin, and bumping resumes once the name is removed. The README's example is a security freeze pending an upstream fix-forward. It is distinct from the `sha-exempt` input: a frozen entry keeps its SHA, whereas an exempt entry has none.